No data comes back for science standards from `find_learning_components_from_standard` or `find_standards_progression_from_standard`, two tools of the Learning Commons Knowledge Graph, so calling them while planning a science lesson is ruled out. What remains available for the subject is a set of three: `find_standard_statement`, `find_curriculum_lessons` and `find_materials_for_lesson`. The list and the warning are part of the Science call sequence in Anthropic's `k12-lesson-plan-creation` skill, from the k12-teacher-skills repository.